# Design note: one HTTP verb, several method names

Beta organization resources in the Anthropic Rust SDK often write with `POST`, yet the Rust method name varies by resource. A wrapper around `client.beta().organization()` has to use the name that each resource provides.

**`add`.** `telemetry_destinations().workspaces().add(WorkspaceAddParams)` posts to `/v1/organizations/telemetry_destinations/{destination_id}/workspaces/{workspace_id}` and returns `BetaTelemetryDestinationWorkspace`. Its counterpart is `remove(WorkspaceRemoveParams)`, a `DELETE` on that path that returns `BetaDeletedTelemetryDestinationWorkspace`.

**`set`.** The Claude Code managed settings of a role-based access control (RBAC) group are written by `claude_code().managed_settings().rbac_groups().set(RbacGroupSetParams)`, which stands where `create` or `update` might be expected. It posts to `/v1/organizations/claude_code/managed_settings/rbac_groups/{rbac_group_id}` and returns `BetaClaudeCodeRbacGroupManagedSettings`, as does the `GET` made by `retrieve(RbacGroupRetrieveParams)`.

**`create` alone.** `apps().project_tag_keys().values().create(ValueCreateParams)` posts to `/v1/organizations/apps/project_tag_keys/{project_tag_key_id}/values` and returns `BetaProjectTagValue`. Its only sibling is `list(ValueListParams)`, a `GET` returning `Page<BetaProjectTagValue>`, so values cannot be updated or deleted through this resource.

**`update` alone.** A project's tags change through `apps().projects().tags().update(TagUpdateParams)`, a `POST` to `/v1/organizations/apps/projects/{claude_project_id}/tags`. It returns `BetaProjectTags`, the same type as the `GET` from `retrieve(TagRetrieveParams)`.

**`create` and `update` together.** Claude Tag Slack channels have both on `claude_tag().slack_channels()`. `create(SlackChannelCreateParams)` posts to `/v1/organizations/claude_tag/slack_channels`, and `update(SlackChannelUpdateParams)` posts to `/v1/organizations/claude_tag/slack_channels/{id}`, the path that `retrieve(SlackChannelRetrieveParams)` reads. All three return `BetaClaudeTagSlackChannel`.